**`/debug` and `/model` in Claude Code 2.1.30**

`/debug` is a Claude Code command with which Claude helps troubleshoot the current session. It was added in Claude Code 2.1.30, released on February 3, 2026. That version also changed an existing command, `/model`, so that it executed immediately where it had previously been queued.